The Content group of the earnings-analysis skill's quality checklist (anthropics/financial-services) has seven items. The beat or miss against estimates must be clearly stated and quantified. Key drivers must be explained, not summed up as "strong performance." Updated estimates are shown old versus new. The price target is either updated or explicitly maintained, and the rating is confirmed or changed with a rationale. Guidance is analyzed if the company provided any, and the impact on the investment thesis is assessed.